Automatic context management is the Claude feature that keeps a long conversation going as it nears the context window limit. The context window is the amount of information Claude can work with in a single chat. When the chat approaches that limit, Claude summarizes earlier messages and carries on, so longer conversations have fewer interruptions. The feature works only for users who have code execution enabled, and rare edge cases, such as very large first messages, may still run into context limits.